Anthropic's guide "The Founder's Playbook: Building an AI-Native Startup" says startups are naturally founder-centric during the Idea and MVP (minimum viable product) stages, because those stages call for full situational awareness and tight feedback loops. At the Launch stage, according to the guide, a founder who still tries to hold every thread personally becomes a bottleneck. The goal it sets is not to remove the founder from the company. It is to build operational systems that free the founder's attention for the decisions only a founder can make.